Tomás administers Claude for a regional newspaper. He added a photo-archive tool and marked it to start switched off. The next morning, an editor working in Word found it active in Claude anyway and asked whether something was broken.

Nothing is broken. For members who sign in through the Enterprise Admin Console, the Claude for Microsoft 365 add-in doesn't use an MCP server's "Default state" setting. A server set to "Off" works like any other server in the add-in.

An editor who doesn't want the archive can switch it off in the add-in's "Connectors" menu. If Tomás wants to make that decision himself, he withholds the server: he removes it in the console for everyone, or sets a server list without it in a group's permission policy. Both methods apply to Claude Desktop as well as the add-in.